Every few weeks, Hannah patches a pattern-matching script that splits a server's log lines into columns for her team's log search tool. As the site reliability engineer on call, she wants to filter by how serious a line is and when it happened, without maintaining a parser.

The server in question is the Claude apps gateway, which signs developers in and forwards their Claude requests, and it can produce structured output itself. Setting the environment variable `CLAUDE_GATEWAY_LOG_FORMAT=json` makes the gateway write its operational log lines as JSON objects with severity, time, and message.

```bash
CLAUDE_GATEWAY_LOG_FORMAT=json claude gateway --config gateway.yaml
```

Hannah sets the variable in the gateway's environment rather than in `gateway.yaml`. How much gets logged is a separate control, `CLAUDE_GATEWAY_LOG_LEVEL`, which takes `debug`, `info`, `warn` or `error` and defaults to `info`.